Should a factory shift-scheduling agent limit its planning model as tightly as allowed, or leave more room? The developer is choosing `max_tokens` on the definition of the Claude advisor tool (`advisor_20260301`, beta, Messages API), which lets an executor model consult a stronger advisor model.

Begin with `max_tokens: 2048`, the recommended starting point. Anthropic measured these results on a hard reasoning benchmark with n = 40 per configuration:

| `max_tokens` | Mean advisor output tokens | Calls truncated |
| --- | --- | --- |
| unset | ~4,200 to 5,900 | n/a |
| 2048 | ~630 to 840 | ~0% |
| 1024 | ~370 to 480 | ~10% |

The 2048 cap reduced output roughly 7x with no detectable quality degradation. The minimum, 1024, reduced it roughly 10x but cut off about one call in ten. Accuracy differences across configurations were within noise at that sample size, so validate on real scheduling tasks.